# Creating a Custom GitHub App for Claude Code Action from the Manifest: The Sequence

Claude Code Action can run with a GitHub App that you own. The recommended and fastest way to create one uses a manifest, a pre-configured app definition that sets up all the required permissions. The work proceeds in four stages.

**First, submit the manifest.** Download the Quick Setup Tool, a file named `create-app.html`, and open it in a web browser. For a personal account, click "Create App for Personal Account". For an organization, type the organization name and click "Create App for Organization". The tool configures the required permissions and submits the manifest for you. The manifest can also be supplied without the tool: take `github-app-manifest.json` from the `anthropics/claude-code-action` repository, visit https://github.com/settings/apps/new for a personal app or your organization's app settings, find the "Create from manifest" option and paste in the JSON content.

**Second, finish the creation flow.** GitHub displays a preview of the app configuration. Confirm the app name, which you can customize, and click "Create GitHub App".

**Third, generate a private key.** GitHub redirects you to the app settings. Scroll to "Private keys", click "Generate a private key" and download the `.pem` file. Keep this file secure.

**Fourth, join the manual procedure.** The remaining work is shared with the manual custom-app setup, starting at its step 3. That step installs the app: open the app's settings page, click "Install App" and select the repositories where you want to use Claude. Configuration of the workflow follows.